**Q: I keep seeing ShipStatic among the Claude marketplace plugins. I assumed Anthropic built it, since it has their verified badge. Is that right, and what does it actually do?**

Anthropic did not build it. ShipStatic is a plugin listed in the Claude marketplace, and its listing names the maker as ShipStatic, the same name as the plugin. The badge you noticed reads "Anthropic verified", which is a label on the listing and is separate from the line that says who made it.

As for its purpose, the listing sums it up in one sentence: "Upload your HTML and get a link to share." By ShipStatic's own description, you hand the plugin an HTML page and it gives you back a link that you can pass along to other people.